Gumloop's linked billing (beta) is the arrangement in which a Claude Platform organization billed directly by Anthropic is linked in Gumloop, so that Anthropic bills the Claude usage there. The customer can draw on an existing Anthropic commitment or pay as you go. Two limits apply: some credits can't be used, and any subscription that Gumloop charges is billed separately.